Central deployment of Claude Desktop for macOS is an option for administrators on Team or Enterprise plans. It lets them roll the app out automatically and then manage both its installations and its updates from one place. An administrator using this approach handles the Mac rollout for the organization instead of leaving each person to set up and maintain a separate copy.